**Questions and answers on building plans with the Conquest MCP Server**

*What is the Conquest MCP Server?*
It is the connection between Conquest and Claude, listed in the Claude marketplace. The listing presents it as Conquest's verifiable AI financial advice engine in Claude and names three uses: creating plans, reviewing client goals and applying SAM strategies.

*What is SAM, and what does it do?*
SAM is short for Strategic Advice Manager®, the AI expert system from Conquest. The listing says that SAM does the math, and it gives this as the reason every number stays explainable and auditable.

*How many tools does the server provide?*
There are 21.

*Which tools create or change a plan?*
A new plan is created with `create_plan`, and an existing one is updated with `update_plan`.

*Which tools find a plan?*
Two tools serve that purpose: `list_plans` lists plans and `search_plans` searches them.

*Are there tools meant for plan authoring?*
Three tools carry that label in their names. They are `get_plan_authoring_context`, `get_plan_authoring_current_data` and `get_plan_authoring_entity_instructions`.

*Does every tool name refer to a plan or a strategy?*
Two do not. The server also offers `get_conquest_context` and `get_service_health`, the only tools in the set whose names mention neither plans nor strategies.